Lena, a tech lead, had a single background Claude Code task split a large dependency upgrade into three separate pull requests. She expected to see a pull request number beside the task, but what appears is a colored `3 PRs`.

That label is how agent view, Claude Code's research-preview list of background sessions (`claude agents`), shows a session linked to more than one pull request. A count replaces the single `#1234`-style number at the right edge of the row. Its color comes from the open pull request that most needs attention, so one glance tells her about the most pressing of the three.

To see each pull request, Lena selects the row and presses `Space`. This opens the peek panel, a preview of the session inside agent view, which lists all of the linked pull requests.